**Is it true that one of Anthropic's open-source Cowork plugins is for making other plugins? And are there any that aren't named after a department?**

Yes on both counts. Plugin Create/Customize, one of the 11 Cowork plugins that Anthropic open-sourced, is for creating and customizing new plugins from scratch. Two others in the collection also carry general names. Productivity manages tasks, calendars, daily workflows, and personal context. Enterprise search finds information across a company's tools and docs. Anthropic says that all 11 were built and used by its own team.